**The audit trail behind the fraud skill's reference tables**

An audit trail for reference data exists on disk in the anthropics/healthcare fraud-detection skill, and no part of the skill depends on it. It consists of the original files that sit next to the DuckDB database `reference.duckdb` after the tables have been loaded. These are the raw CSVs and unzipped TXTs, which the skill keeps in place and does not delete.